Step 3, Model-Portfolio Mapping, is the part of the portfolio-rebalance-review skill in Anthropic's Claude for Financial Advisors plugin that scores a household's holdings against a model portfolio. The skill tells Claude where the model comes from. When BlackRock Advisor Center is connected, Claude takes both the model lineup and the chosen model's holdings from it. When it isn't connected, Claude works from a model definition that the advisor supplies. If the advisor supplies none, Claude says so and skips the mapping rather than scoring against an assumed model.